**Literal instruction following sounds like a pure downside to me. We pull fields out of invoices in a batch pipeline. Would Claude Sonnet 5's literalism hurt us there?**

Your workload is one of the kinds that tends to benefit. The payoff of Claude Sonnet 5's literalism is precision: it doesn't infer requests you left unstated, and it doesn't quietly stretch an instruction from one item to another.

That behavior generally performs better in three settings: API use cases with carefully tuned prompts, structured extraction, and pipelines where predictable behavior matters. Invoice extraction in a batch job matches at least two of them.

The cost is on your side of the prompt. If a rule should cover all fields or all line items, state that scope explicitly, particularly when Claude Sonnet 5 runs at lower effort levels.